**I'm building a report on chat activity across our Claude Enterprise organization. What do the audit logs give me for conversations?**

Three events cover them: `conversation_created`, `conversation_renamed` and `conversation_deleted`. All three have the entity type `chat_conversation`, which represents a chat with Claude that is either standalone or part of a project, and all were added on 2024-09-04. The entity's metadata includes `project_uuid` when the conversation belongs to a project. You won't get what was said: chat titles and content aren't exportable in audit logs, only unique identifiers. Primary Owners can get chat inputs and outputs through data exports instead.